**Once a stream from Claude has started, I figure billing is settled and I can stop watching for billing errors. Fair?**

Not quite. In Claude Platform OAuth linked billing (beta), where a request is billed to the customer's linked Claude organization, one error code can also show up inside a streamed reply: `linked_organization_billing_unavailable`. It isn't limited to arriving as an HTTP error status.

If your code inspects only the status of the initial response, it can miss this error. Check for `linked_organization_billing_unavailable` in two places: the handler that catches refused requests and the code that consumes the stream.